**A weekly digest assembled from known lookups**

Every week a job has Claude call tools to pull sales figures and then write a digest that is read days later. Nobody is watching for the result, and the lookups are predictable, so code can gather them beforehand and send everything as a single request. Provided that collapsing the loop this way leaves the model's reasoning unchanged, the job fits the Claude Batch API. A version with a person waiting on the answer would not fit.